A recruiting platform built on Claude in Microsoft Foundry drafts interview follow-up questions while a call is under way, so replies need to arrive sooner. The developer's configuration names `claude-fable-5-2`, and it isn't obvious how to get the quicker variant on this platform.

Fast mode is available for Claude Fable 5.2 in Messages API requests, and on Claude in Microsoft Foundry it has a model ID of its own, `claude-fable-5-2-fast`:

```json
"model": "claude-fable-5-2-fast"
```

One condition applies on Foundry: fast mode for Claude Fable 5.2 is available for deployments hosted on Anthropic. The developer confirms how the deployment is hosted before changing the configuration. The separate ID is a Foundry detail. Claude Fable 5.2 also has fast mode on the Claude API and on Claude Models on Google Cloud, both Anthropic managed and Google managed.